Retry first, quit and reopen Claude Desktop if the error card comes back, and only then reinstall (macOS or Linux) or update (Windows, without uninstalling or resetting the MSIX package). That order applies when the SSH sign-in helper, which displays OpenSSH prompts, has trouble with its test run or startup. Under **View details**, the `What failed:` line then reads `its test run failed`, `its test run timed out`, `its test run sent no answer`, `its test run could not be started`, or, on Windows, `it failed while starting up`.